**Third-party authentication without running a secret store**

Developers who want Claude Managed Agents sessions to authenticate with third-party services do not need their own secret store. Credentials are registered a single time, OAuth refresh is left to Anthropic, and secret values can be written but never read back. One caution applies: scope is the whole workspace, so any holder of a workspace key can reference the credentials, and revocation means a delete or an archive. Sessions point to them through `vault_ids` at creation. The container is a vault, identified by `vlt_…` and defined with `display_name` plus optional `metadata`.